**Q: How does Tabnine know whether Claude is making any difference? Is there a concrete measurement?**

Tabnine measures Claude's impact through real-world usage data, according to Anthropic's case study on the AI coding assistant. The example given is summarization: generating summaries of code or documentation with Claude was 50% faster than with other models that Tabnine tested. The comparison group is therefore the set of models Tabnine itself tried, and the figure applies to that task. The only Claude version the case study names is Claude 3.5 Sonnet, which appears in its description of Tabnine's earlier evaluation of models.